**Narrowing the reach of a Claude Tag custom connector**

A Claude Tag custom connector, used for services outside the **Add a connector** list, can be given narrower reach in three ways:

* **Some channels**: restrict the connector on its own page.
* **One workspace or channel**: on that place's page, click **Add** under **Claude's access**, select **Connector**, select **Custom connector** under **Connect new** on the **Connectors** tab, and click **Continue**.
* **The places a bundle applies**: open the bundle's page, click **Add** under **What's in it**, choose **Connector**, and select **Custom connector**.